**Troubleshooting: computer use or folders are missing in Claude Duet for Mac**

*Symptom.* A member of a Team or Enterprise organization can't use computer use or folders in Claude Duet for Mac. Computer use, which is in beta and off by default, lets Claude see, click, and type in apps the member allows. Folders let Claude search and read files in folders the member adds. On Enterprise plans, the Mac app itself is in private beta.

*First check.* Confirm that an Owner or Primary Owner turned on Organization settings > Capabilities > Claude Desktop > Computer use, which covers both features. If that setting is on, look at which features are missing.

*Both features are missing.* Two organization-level causes remove computer use and folders together:

1. The organization has one of these: the HIPAA-ready configuration, zero data retention (ZDR) for Claude Code, customer-managed encryption keys (CMEK), a custom data retention period, or FERPA or K-12 settings. Neither feature is offered to such organizations.
2. The organization blocks unattended use. That block makes both features unavailable.

*Only folders are missing.* See whether an admin limited Claude Desktop's folders in Organization settings. With that limit in place, Claude Duet has no folders at all.

*Only computer use is missing.* Inspect the configuration profile for the preference domain `com.anthropic.aibo.macOS`. When the profile enforces `computerUseEnabled` set to `false`, computer use is off. That key doesn't turn off folders, so it can't explain a missing folders feature, and it does explain a Mac where folders work but app control doesn't.